**`BrowserCoordinateTarget`**

`BrowserCoordinateTarget` is an object in the Claude Messages API that describes a point in the browser viewport. Its `type` is `"coordinate"`. The number `x` counts pixels from the left edge of the viewport, and the number `y` counts pixels from the top edge. Both have a minimum of 0. The unit is viewport pixels, the same frame as a full-viewport screenshot.

```json
{
  "type": "coordinate",
  "x": 250,
  "y": 80
}
```